S&P Global - Adaptive Retrieval is a plugin listed in the Claude marketplace under the tagline "Flexible data access for complex workflows." Its listing says that it is designed for open-ended, complex workflows where the data path isn't predefined, meaning work in which the route to the needed data has not been fixed in advance.